**Checking whether a model accepts PDFs, images, batches or async tools in Terraform**

To learn from Terraform whether a model accepts PDF or image content blocks, supports the Batch API or citation generation, accepts async tools, or lets code it runs in the code execution tool call the request's other tools, you read one Boolean per question. The Anthropic Terraform provider (`anthropics/anthropic`, in public beta) reports these in its `anthropic_models` data source as `pdf_input`, `image_input`, `batch`, `citations`, `async_tools` and `code_execution` under `items.capabilities`. None of the six has any field besides the read-only `supported`.

```
items.capabilities.pdf_input.supported
```